**How do I check whether my Zoom tokens are actually set for the Zoom plugin's MCP connectors?**

Run the two commands from the Zoom plugin's zoom-mcp runbook in your shell:

```bash
echo "${ZOOM_MCP_ACCESS_TOKEN:+set}"
echo "${ZOOM_DOCS_MCP_ACCESS_TOKEN:+set}"
```

The first line tests the token for the bundled Zoom MCP connector, and the second tests the token for the Zoom Docs connector. Each prints the word `set` when its variable holds a value. If a line comes back empty, that token still needs to be exported, and the runbook points you to the zoom-mcp skill's `concepts/oauth-setup.md` guide for how to do it.